Every request to Claude Haiku 5.5 needs a user turn in the last position of its `messages` array. A developer who used to start the model's reply for it on Claude Haiku 4.5, by closing the array with a partial assistant turn, will get an error after switching models. That technique is called assistant message prefill, and its rejection on Claude Haiku 5.5 is a breaking change that requires restructuring the request.